`CLAUDE_CODE_BS_AS_CTRL_BACKSPACE=0` is the environment variable setting that fixes Backspace deleting a whole word in Claude Code on Windows. It applies when the terminal sends `^H` for plain Backspace, which Claude Code on Windows reads as the word-deleting Ctrl+Backspace (except when `TERM_PROGRAM` is `mintty` or `TERM` is `cygwin`). With the variable at `0`, Backspace erases one character per press, and so does Ctrl+H.

```
CLAUDE_CODE_BS_AS_CTRL_BACKSPACE=0
```